**`v2` has traces and a patch but shows no data in the eval report. Why? (claude-api skill)**

Check whether `v2/` contains `results.jsonl`. The claude-api skill's report builder needs that file in every variant directory, where a variant is one version of the app under test (`baseline`, `v1`, `v2` and so on). It holds one JSON object per case and supplies the per-case scores, the perf metrics such as `latency_s` and `usage`, and the tags. Without it, the variant has no data.

The other files serve different purposes. The files in `traces/` are transcripts, and `change.patch` is the diff of what you edited. Have your runner write `results.jsonl` into `v2/` just as it did for `baseline/`.